Someone who has added the FXMacroData plugin to Claude may want to check the hosted FXMacroData connection before asking for economic or currency research. One slash command in the plugin performs that check, and it also checks the no-key USD (US dollar) catalogue. The command that covers both the connection and the catalogue is `/connection-check`.